A consultant is asked to report on fintech fundraising but has no list of which companies to check. The funding-digest skill in the S&P Global plugin builds that list, called the company universe, for each sector through what it calls a validated bootstrapping approach. It has four steps:

1. Seed companies from domain knowledge, using `references/sector-seeds.md`.
2. Pre-validate all seeds immediately with `get_info_from_identifiers`.
3. Expand through competitors with `get_competitors_from_identifiers`, using only the seeds that resolved.
4. Validate the expanded universe with `get_info_from_identifiers` again.

Validation happens twice, once on the starting names and once on the competitors that are added. The skill calls the pre-validation call the cheapest and most reliable way to catch problems early, before any funding tool is used.